Pointing Helm at one exact, verified build of the Claude Enterprise MCP tunnel chart takes two values, a version after a colon and a digest after an `@`. Both are needed again for every change you make to the deployment later, which is why they get recorded next to `values.yaml`. Joined to the chart's name, they form `tunnel:<chart-version>@<chart-digest>`, and the full reference is:

```text
oci://us-docker.pkg.dev/anthropic-public-registry/charts/tunnel:<chart-version>@<chart-digest>
```